**If we decide next quarter to keep transcripts in our EFS bucket too, do we redo the AWS setup?**

No update is needed. Every Enterprise Frontier Safeguards (EFS) bucket setup creates all seven IAM roles up front, used or not, so the transcripts role is already there when your choice of what to keep changes.

That role lets Anthropic write transcripts under `transcripts/`, and list and permanently delete them in that folder. Reading a transcript is not possible through it. Each Anthropic session states its job in a source identity, for example `anthropic-efs-transcripts-removal`, and CloudTrail records that identity.